# How to pause and resume headless runs in Claude Code

A headless session is a Claude Code run started in print mode with `claude -p`. Versions 2.1.89 and 2.1.90 changed how such runs start, pause and show up afterward.

**1. Decide whether to wait for MCP servers.** MCP servers supply extra tools to Claude Code. Since 2.1.89, a `-p` run can skip the wait for their connections entirely if you set this variable:

```bash
MCP_CONNECTION_NONBLOCKING=true
```

That release also bounded connections to servers given through `--mcp-config` at 5 seconds, where startup had previously blocked on the slowest server.

**2. Pause at a tool call.** Have a `PreToolUse` hook return the permission decision `"defer"`, which was added in 2.1.89. The headless session pauses at that tool call.

**3. Pick the run back up.** Resume it with both flags, and the hook evaluates the call again:

```bash
claude -p --resume
```

**4. Do not search the picker for these runs.** From 2.1.90 onward, the `--resume` picker leaves out sessions that `claude -p` or SDK invocations created.

**5. Review commands that relied on automatic approval.** Version 2.1.90 removed `Get-DnsClientCache` and `ipconfig /displaydns` from auto-allow to protect DNS cache privacy, and it made `.husky` a protected directory in acceptEdits mode.